Claude for Teams and Claude for Enterprise, the two plans recommended for most organizations deploying Claude Code, are priced differently. Claude for Teams is a per-seat subscription, and pay-as-you-go (PAYG) billing is also available with it. Claude for Enterprise pricing is arranged by contacting Anthropic sales.